Diego inherited a long email-drafting prompt dotted with fill-in slots. He has been scrolling through it and noting each slot name on paper, and he isn't sure he caught them all.

The Claude Cookbook notebook "Generate synthetic test data for your prompt template" (August 16, 2024) has a Python helper for this, `extract_variables`. The notebook calls the slots variables, placeholders written in double curly braces such as `{{thing1}}`. The function finds them with a regular expression:

```python
import re

def extract_variables(prompt_template):
    """Extract variables from a prompt template."""
    pattern = r"{{([^}]+)}}"
    variables = re.findall(pattern, prompt_template)
    return set(variables)
```

`re.findall` collects the text between each pair of double braces, and the function returns the names as a set. A variable that Diego's template uses three times therefore appears once in the result.